**I assumed Claude could only read documents in Productboard, not change them. Is that so?**

That assumption is mistaken. The Productboard connector for Claude lists tools for creating and editing documents as well as for reading and searching them:

- `documents_create_document`
- `documents_get_document`
- `documents_edit_document`
- `documents_replace_document_content`
- `documents_search_product_documents`
- `documents_get_document_guide`

These six belong to the 13 tools whose names begin with `documents_`, out of 24 tools in total. Productboard is a product management platform where teams write specs, plan features and initiatives, and capture customer feedback. Claude sees only what you can see in Productboard, and a workspace admin needs to turn on MCP access before you can use the connector.